Programmatic tool calling is the Claude Platform feature that lets Claude call your tools from code running in a code execution container, used through the Messages API on select models. It is not HIPAA eligible. This status sits alongside its other data handling term, which is that the feature is also not eligible for zero data retention.